**Q: Checking my reading of OpenShell's API: when I look up one proposal, the reviewer's note and the automated verdict come back as separate fields?**

Correct. NVIDIA OpenShell's `GET /v1/proposals/{chunk_id}`, on the sandbox-local API at `http://policy.local`, returns the immediate state of one proposal. The `chunk_id` is one of the `accepted_chunk_ids` returned when the proposal was submitted. The OpenShell Policy Advisor guide from v0.1.2 lists three fields:

- `status` is `pending`, `approved` or `rejected`.
- `rejection_reason` is the reviewer's free-form note, and it is set only on a reject.
- `validation_result` is the verdict of the gateway's prover on this chunk, and it may be empty.

The human's words therefore appear in `rejection_reason`, while the automated check reports in `validation_result`.